Adaptive thinking, in which the model decides how much to think, is the single thinking mode that Claude Fable 5.2 (`claude-fable-5-2`) has. It stays on at all times, and no setting lets a developer disable it. Extended thinking, the manual `budget_tokens` mode, belongs to earlier models and is not an alternative here. The depth of thinking on Claude Fable 5.2 is controlled through the effort parameter.